`"ttl": "1h"` inside a `cache_control` definition selects the 1-hour lifetime for Claude prompt caching, at additional cost. It suits prompts likely to be reused less often than every 5 minutes but more often than every hour. One example is an agentic side-agent whose work runs longer than 5 minutes. Another is a long chat conversation in which the user might not answer within the next 5 minutes.

```json
"cache_control": {
  "type": "ephemeral",
  "ttl": "1h"
}
```